**Can I use it here? Availability boundaries from June 9 and 10, 2026**

Several Claude Platform releases in this window came with a limit on who could use them or where.

| Release | Available | Boundary |
|---|---|---|
| Claude Fable 5 (`claude-fable-5`) | All customers, as Anthropic's most capable model open to everyone | Required 30-day data retention; excluded under zero data retention |
| Claude Mythos 5 (`claude-mythos-5`) | Project Glasswing participants | Launched for that group |
| `fallbacks` parameter | Claude API and Claude Platform on AWS | Beta and opt-in; unsupported on the Message Batches API |
| Swift package | iOS 27, macOS 27, visionOS 27, watchOS 27 (beta) | Package in beta |
| `GET /v1/compliance/activities` | Added to Claude Platform on AWS, June 9 | Authorized by IAM action `ListComplianceActivities` |
| `GET /v1/environments/{id}/work` | Added to Claude Platform on AWS, June 10 | Authorized by IAM action `GetEnvironment` |

The first four rows date from June 9. The `fallbacks` parameter answered a behavior of Claude Fable 5, whose safety classifiers ran on requests and during generation and returned `stop_reason: "refusal"` through the Messages API on a decline. Opting in re-ran the refused request on another model, billed at that model's rates.

The Swift package placed Claude in Apple's Foundation Models framework as a server-side `LanguageModel`, callable through the `LanguageModelSession` API that Apple's on-device model also uses.

Of the two endpoints, the first is the Compliance API's Activity Feed, and the second lists the pending work of a self-hosted sandbox.